Two currency pairs are on a strategist's shortlist. One pays more per year but swings more, and she wants a single figure that sets the income against the risk.

The LSEG Financial Analytics Plugin's `/analyze-fx-carry` command, in the GitHub repository anthropics/financial-services, computes the carry-to-vol ratio, defined as:

```
carry-to-vol ratio = annualized carry / ATM implied vol
```

Annualized carry is computed from the `fx_forward_price` result at the target tenor. ATM (at-the-money) implied volatility at that tenor comes from `fx_vol_surface`. As a made-up illustration, 4% annualized carry against 10% ATM implied vol gives 0.4, while 5% against 20% gives 0.25. The command works on one currency pair, so she runs it for each. Each report leads with this ratio and an overall assessment.